**One name in the code, another for the tool**

A developer building a Model Context Protocol (MCP) server in Python can call a function one thing and publish it as a tool under a different name. A function defined as `read_document` can appear as the tool `read_doc_contents`. Matching names work too, as with a function and a tool both called `edit_document`. In version 1 of the MCP Python SDK, the tool's name is whatever the `name` argument of the `@mcp.tool` decorator says, with `mcp` being a `FastMCP` server:

```python
@mcp.tool(
    name="read_doc_contents",
    description="Read the contents of a document and return it as a string."
)
def read_document(
    doc_id: str = Field(description="Id of the document to read")
):
    ...
```